Henrik, a veteran property manager, asked Claude to learn how he writes move-out inspection summaries. Claude replied with questions, and he is tempted to answer each in three words because the work feels obvious after twenty years.

Those questions are the second step of creating a Claude skill, a reusable playbook for a workflow, through conversation. Claude asks about concrete usage, for example "Can you give examples of when you'd use this skill?" It also asks about process, such as "What makes output good for this type of work?" Henrik's answers should carry enough detail that someone capable but unfamiliar with his work could follow the approach. In his case that means naming the situations that call for a summary, walking through his steps in order, and spelling out what separates a good summary from a weak one.